`/schedule` in Claude Code gives a fuller explanation about MCP servers as of version 2.1.251. It now tells the user that MCP servers configured in Claude Code can't be attached to cloud routines. Earlier versions showed only a bare "No MCP connectors" message in its place.